On one coverage team, three bankers describe progress three ways: "early", "out to buyers" and "nearly there". The staffer who compiles their updates cannot count how many transactions stand at each point, and he wants a shared vocabulary.

A fixed sequence comes with the deal-tracker skill in the investment-banking plugin of Anthropic's anthropics/financial-services repository. Claude records a stage for each deal at setup, drawn from eight stages in this order:

Pre-mandate → Engaged → Marketing → IOI → Diligence → Final bids → Signing → Close

IOI stands for indication of interest. In this ordering, Diligence falls after IOI and before Final bids, and Signing is a separate stage from Close. The skill's weekly pipeline summary reports total active deals by stage, which is the count the staffer has been trying to produce.